**`fallbacks` on one batch entry rejects them all**

`fallbacks`, the request field for the Claude API's server-side fallback beta (an automatic retry of a refused request on another model), has a batch-wide effect when it appears in a batch. The API doesn't fail just the request that carries it; it rejects the batch as a whole with a 400 `invalid_request_error`. To fix this, remove the field from each request that sets it, submit the batch again, and retry any refused batch requests separately.